Revoking a certificate authority (CA) for an MCP tunnel in Claude Enterprise takes effect at once: requests fail immediately on any install of the tunnel stack that still uses the revoked CA. The failures continue until one of two things happens. Either an Owner (Owner or Primary Owner) adds the CA again, or you replace it. Because of this, print each install's CA fingerprint before asking for a revocation.